# What the AI Fluency Index Measures

The AI Fluency Index is an Anthropic Education Report, originally published on February 23, 2026. It asks whether people who use AI in daily life are developing the skills to use it well. To study this, it measures 11 observable behaviors across thousands of Claude.ai conversations. Anthropic presents the result as a baseline: a measurement of how people collaborate with AI at one point in time, against which later changes in those behaviors can be tracked as models change.

## The framework

Anthropic quantified fluency with the 4D AI Fluency Framework, which Professors Rick Dakan and Joseph Feller developed in collaboration with Anthropic. The framework helps define 24 specific behaviors that are taken to exemplify safe and effective collaboration between humans and AI.

Only 11 of the 24 are directly observable when a person interacts with Claude on Claude.ai or Claude Code. The remaining 13 take place outside the chat interface. Being honest about AI's role in one's work is one example, and considering the consequences of sharing AI-generated output is another. The February 2026 study did not measure these 13, although Anthropic describes them as arguably some of the most consequential dimensions of fluency.

## The sample

Using its privacy-preserving analysis tool, Anthropic studied 9,830 anonymized conversations held on Claude.ai during a 7-day window in January 2026. Each conversation included several back-and-forths with Claude. The analysis recorded whether each of the 11 behaviors was present or absent, and a single conversation could show evidence of more than one. As a reliability check, Anthropic compared results across the days of the week and across the languages in the sample, and found them consistent.